`infrastructure/test/` is where the CDK infrastructure tests live in the Long-Horizon Coding Agent Demo, Anthropic's archived AWS re:Invent 2025 project. The agent generates these tests itself. They are written for Jest, and they check the CloudFormation output after running this AWS CDK command:

```bash
cdk synth
```

They form one of the demo's three testing layers.